**Network errors, 429s and 5xx statuses when answering a call**

After a network error, a client may not know whether its answer to a tool call reached the server. In Claude Managed Agents (beta) sessions with async tools, that failure, a 429 and a 5xx status are all handled the same way: repeat the send. Giving up leaves the call waiting, since it stays open until a result comes in. If the first attempt did land, the duplicate changes nothing for the call. For a custom tool, the event to resend is `user.custom_tool_result`.